**Q: I asked Claude to build me a little interactive tool, and the artifact is just showing an error. Do I have to figure out the code myself?**

No. When an artifact (the tool, page, or document that Claude builds beside your conversation) generates an error, look near the error message for a button labeled "Try fixing with Claude." Clicking it copies the error details into a new message. You still need to send that message yourself, and then Claude diagnoses the issue and suggests a fix.

Claude will attempt the repair, but success isn't guaranteed. Some artifact errors need more troubleshooting.